**Q: How long does the Virtual Claude Workshop run, and is it a one-off event I might miss?**

The Virtual Claude Workshop lasts 1.5 hours, and it isn't a single date. Anthropic offers it as multiple sessions, so you choose your preferred date and time on the form. The workshop is presented with Tenex, and Anthropic calls it a product experience: a session built around Claude itself, the people who make it, and the weekly work of the business leaders who attend. If one date doesn't suit your calendar, pick another of the listed sessions.